**The minimum frontmatter for a Claude Code skill**

No field is mandatory in the YAML frontmatter of a Claude Code skill, so a `SKILL.md` can leave out any of them. Claude still needs a way to judge when the skill applies to the work at hand, and one field exists for that purpose. If you fill in just a single field, make it the recommended one, `description`.

```yaml
---
description: Deploy the application to production
---
```